Where does a Zod schema go when you want Claude's reply as schema-shaped JSON from TypeScript? It goes into the `format` field of `output_config`, wrapped first by a helper, and the call to make is `client.messages.parse()`. This is how the Claude TypeScript SDK exposes structured outputs. The wrapper is named `zodOutputFormat()`, and its import path ends in `helpers/zod`.

```typescript
import { z } from "zod";
import { zodOutputFormat } from "@anthropic-ai/sdk/helpers/zod";

const RsvpSchema = z.object({ guest: z.string(), attending: z.boolean() });

const client = new Anthropic();
const reply = await client.messages.parse({
  model: "claude-opus-5-6",
  max_tokens: 1024,
  messages: [{ role: "user", content: "Extract the RSVP: Maria says she'll be there." }],
  output_config: { format: zodOutputFormat(RsvpSchema) }
});
```